**Which strings work as project tag values**

`Sales, North America` is an acceptable string for tagging a Claude project, since commas and inner spaces are fine. `Anthropic:internal` is not, because the prefix `anthropic:` is barred regardless of case. An empty string fails, as does one longer than 256 characters or one with leading or trailing whitespace. So does text holding a tab, a line break, another control character or an invisible character, such as a zero-width space or a joiner within a combined emoji. These are the character rules for values in the Claude Admin API's project tags beta.